When a Claude request with a PDF fails even though the page count is under the limit, the size or density of the file is a likely cause. This can happen with large PDFs even when they are referenced through the Files API. Try sending the document in sections, and for a big file try downsampling its embedded images, since every page gets handled as an image. Files packed with small fonts, complex tables, or heavy graphics, called dense PDFs, can fill the context window first.